The weekly-prep-brief skill belongs to the Common Room plugin, a partner-built plugin kept in the anthropics/knowledge-work-plugins repository on GitHub, at `partner-built/common-room/skills/weekly-prep-brief/SKILL.md`. Its job is to produce a comprehensive weekly briefing that covers every external call a sales rep has in the next 7 days. The plugin around it connects Claude to Common Room's MCP server and supplies ten skills for common rep workflows.